A graduate researcher writes code on a Mac laptop, but his simulations live on a lab server down the hall, and he wants Claude working on that remote machine. The April 14, 2026 redesign of the Claude Code desktop app extended SSH support to Mac, alongside the existing Linux support. SSH is the means by which the app points a session at a remote machine.

Because of that change, sessions can be directed at remote machines from either platform, so his Mac can now do what a labmate's Linux workstation does. The other options remain in place: the desktop app still runs sessions locally or in the cloud.